# Runbook: retiring a Google Cloud identity from Claude Tag

Retiring a Google Cloud identity connection has a Claude side and a Google side. Completing the first doesn't complete the second.

## On the Claude side

1. As an organization Owner or a Claude Tag admin, open the **Federated agent access** page under **Claude Tag** in the admin settings sidebar.
2. Find the identity's row in the **Cloud roles** table and click **Remove**.
3. Click **Remove role** in the confirmation.

Within about a minute, Claude stops using the identity. This covers threads that were already running as well as new ones. The connection also disappears from the access bundle that held it.

One thing outlasts the removal: a Google credential obtained in an earlier token exchange remains valid with Google until it expires.

## On the Google side

To end the trust there too, take one of two actions: delete the workload identity provider, or remove the IAM bindings.

Next, review any VPC Service Controls rules that you added for this identity, and remove those that nothing else uses. There can be an ingress rule for each request type and, if a request crossed the perimeter, an egress rule.

Pay attention to the ingress rule for the token exchange. It covers `sts.googleapis.com` in the workload identity pool's project and allows any identity (`ANY_IDENTITY`), so it doesn't name Claude's identity as its allowed caller. While it exists, anyone can send a token to any workload identity pool in that project, although each pool's provider still decides which tokens to accept. If nothing else relies on that rule, delete it with the others.